Four endpoints, in public beta as of May 7, 2026, return token usage and cost in US dollars from the Claude Enterprise Analytics API. Two have "usage" in their names and two have "cost." The usage endpoints are called `usage_report` and `user_usage_report`, and the cost endpoints are called `cost_report` and `user_cost_report`.